On Windows, servers and shells that Claude Code had started inside a worktree could prevent the worktree's folder from being deleted. Release 2.1.286 addressed this by changing the sequence, so that those processes are stopped first and the removal follows. The action whose order changed is Remove worktree, offered by `/exit`.